Getting from raw company information to a finished anonymous teaser takes four stages in one published workflow. Inputs are collected first, the one-page structure is laid out second, the draft is checked for anything that could identify the company third, and the output comes last. The headings for these stages are Gather Inputs, Teaser Structure, Anonymization Check and Output, and they make up the workflow of the teaser skill in the Investment Banking plugin of Anthropic's anthropics/financial-services repository on GitHub.